An edit can raise the eval score of a Claude-powered app and still be something the owner would sensibly refuse, because nothing was broken and the edit reflects a choice. Merging should not be all or nothing in that case. To support selective acceptance, the final report of an eval hill-climb (`/claude-api hillclimb`) tags each change currently in the codebase: fixes for broken behavior are `[REQUIRED]`, and score-improving judgment calls are `[TUNE]`.